**Why the Python MCP weather server rounds coordinates to 4 decimals**

Coordinates with more than 4 decimal places get redirected by the National Weather Service API. To avoid that, the Python Model Context Protocol (MCP) weather tutorial, built on SDK 2.4.0 or higher, rounds both values as it builds the URL of the forecast grid endpoint under `/points/`, which is requested before the forecast itself. Accepted inputs run from -90 to 90 for latitude and from -180 to 180 for longitude. The rounding happens at the start of the `get_forecast` tool, where `NWS_API_BASE` is `https://api.weather.gov`.

```python
points_url = f"{NWS_API_BASE}/points/{latitude:.4f},{longitude:.4f}"
```